Validating an extended thinking request before it goes to the Claude API takes three size checks. Is the thinking budget at least 1,024? When interleaving (thinking after tool results) is not in effect, is it strictly below `max_tokens`? When the `interleaved-thinking-2025-05-14` beta is sent, does it fit within the model's context window? A failed check produces a 400 `invalid_request_error`, and the field under test each time is `budget_tokens`.